**`#feed_messages` and `runner.params =` during a compaction (Ruby)**

`#feed_messages` and assigning `runner.params = …` are the ways to change messages that the Anthropic Ruby SDK's beta tool runner notices during a run; editing the array in place is not detected while a compaction is in progress. One restriction applies with the `compact-2026-09-04` beta. While you handle the compaction response (the summary message) in an `#each_message` or `#each_streaming` block, `#feed_messages` raises an `ArgumentError`, and so does assigning params with different `messages`, because the response is about to replace them. Other params can still be changed.

```ruby
runner.params.update(max_tokens: 9999)
```